**Briefing for a new engineer: where strict tools run and whose terms apply**

You will see `strict: true` on tool definitions in Claude requests. That flag enables strict tool use, a stable feature that validates tool parameters against the tool's JSON Schema so that functions receive correctly typed arguments.

**Models and API.** Every model supports it through the Messages API, at `/v1/messages`.

**Platforms.** Seven platforms offer it through that API:

1. Claude API
2. Amazon Bedrock
3. Amazon Bedrock (bedrock-runtime)
4. Claude Platform on AWS
5. Claude Models on Google Cloud (Anthropic managed)
6. Claude Models on Google Cloud (Google managed)
7. Microsoft Foundry

**Data handling.** If you already know the terms for structured outputs, the feature that returns validated JSON responses, you know these too. The two features compile schemas through one grammar pipeline, so the structured outputs terms extend to strict tools: the JSON schema alone is cached, and it stays for no more than 24 hours after its last use.

**Eligibility.** Two statuses apply to the `/v1/messages` endpoint, and each comes with a condition that you should always quote alongside it. For zero data retention, strict tool use is eligible on a qualified basis, since Covered Models are subject to restrictions. For HIPAA readiness it is eligible on the condition that protected health information (PHI) never appears in a JSON schema definition.

When a colleague asks whether a given model can use strict tools, the answer is yes. When the question is about zero data retention or HIPAA, give the status together with its condition.